Anthropic's Trust Portal serves two purposes related to compliance. It provides more information about the credentials that Anthropic maintains, and it is where people request copies of Anthropic's compliance documentation. For commercial products such as Claude for Work and the Anthropic API, those credentials are a HIPAA-ready configuration (BAA available), ISO 27001:2022, ISO/IEC 42001:2023 and SOC 2 Type I & Type II.